Claude Models on Google Cloud (Anthropic managed) supports adaptive thinking in the Messages API and in Managed Agents. Adaptive thinking means that Claude decides for each request whether to think and for how long. Both APIs cover Claude Fable 5.2, Mythos 5.2, Fable 5.1, Mythos 5.1, Fable 5, Mythos 5, Opus 5.6, Opus 5.5, Opus 5, Opus 4.8, Opus 4.7, Opus 4.6, Sonnet 5.6, Sonnet 5.5, Sonnet 5, Sonnet 4.6, and Haiku 5.5.